**Q: My PR had no Claude check at all, so I asked for a review in a comment. It got the 👀 emoji, which means it's on its way, correct?**

That reaction doesn't confirm a review is coming. You took the right first step: when a pull request has no **Claude Code Review** check run, no review has started, and the thing to do is comment `@claude review`. The sign that Code Review picked up the request is a **Claude Code Review** check run titled **Code review queued...** or **Code review in progress...**.

If neither appears, check four possible causes: Code Review isn't on for the repository, the comment didn't meet the conditions for commands, you lack write access, or the budget ran out.